**`Only a teammate can approve a shutdown request`**

Claude Code returns this refusal when an agent team shutdown approval comes from a session that isn't running as a teammate. Nothing is sent and nothing shuts down. The text lands in the sending session's tool result:

```text
Only a teammate can approve a shutdown request, and this session is not running as one. Nothing was sent. To shut down a teammate, send that teammate a shutdown_request message. The teammate is the one that approves it.
```

As the message explains, the way to stop a teammate is to send it a `shutdown_request`, and approval is the teammate's own step.